**Setup tokens and connect tokens outlast Archive**

Setup tokens and connect tokens of a Claude Enterprise MCP tunnel are left unrevoked by archiving. In a compromise, the Owner goes to the **Tunnels** page, sets **Status** to **All**, opens the archived tunnel, and revokes each token listed under **Setup tokens** and under **Connect tokens**. A failed revoke is reported to the engineer who runs the stack. This step is skipped for a tunnel whose banner said "This is a beta tunnel."